Badly formatted YAML at the top of a Claude skill stops the skill from uploading. Leaving out the `---` delimiters or failing to close a quotation mark are the common mistakes Anthropic points to. Well-formed frontmatter, the YAML block with the skill's name and description, looks like this:

```yaml
---
name: my-skill
description: Does things
---
```

In the troubleshooting part of "The Complete Guide to Building Skills for Claude", a YAML formatting problem is the stated cause of the error "Invalid frontmatter".